The developer of a public comparison site for AI APIs has two blank cells left in one row. The row covers Claude agents that write programs to direct many other agents, and the cells are headed "Zero data retention" and "HIPAA."

That row describes dynamic workflows, a beta feature of Claude Managed Agents. Both cells get the same status, but only one gets a footnote:

| Item | Status | Exception |
| --- | --- | --- |
| Zero data retention (ZDR) | Not eligible | Self-hosted Managed Agents under Legacy ZDR |
| HIPAA | Not eligible | None listed |

On the ZDR side, sessions are stateful resources, and their transcripts persist until you delete them. On the HIPAA side, the status applies to all Managed Agents sub-features. She should not copy the self-hosted footnote into the HIPAA cell, because it belongs to ZDR alone.